**Notify Anthropic** is the step that reports a compromised MCP tunnel in Claude Enterprise. It consists of contacting your Anthropic account team and including any revoke that failed. It's the first step of reporting and investigating the incident, and it comes after the connectors are removed and before OAuth tokens and secrets are rotated and the logs are reviewed.